**Our MCP Working Group was already running before SEP-2149. I assumed we had to apply again from zero. Was that right?**

No re-application was needed. SEP-2149, the Model Context Protocol (MCP) group governance and charter template proposal created 2025-01-15, grandfathered in the Working Groups and Interest Groups that existed when it was accepted. They were recognized as valid groups and did not have to go through the formation process in the SEP's Section 1.9.

One obligation came with that recognition. Each existing group had to create a charter conforming to the template in Part 2 of the SEP within 8 weeks of acceptance. The charter documents a group's mission, scope, leadership and work. A group that missed the 8-week deadline would be considered inactive and subject to retirement.